Claiming a work item in a self-hosted Claude Managed Agents environment has two routes in the SDK. One is the mid-level poller. The other is the always-on `.run()` loop of `EnvironmentWorker`, the class that wraps polling, dispatch and tool execution. A developer who wants to claim and process just one item may look for `run_one()` on that class, but `EnvironmentWorker` has no method by that name.